File IDs in the new projects experience can go stale in the Claude Compliance API. A request that uses an ID from before the file's most recent save usually returns 404, although the file itself remains. This is an exception to the API's general pattern, in which a 404 on a previously known ID usually means that the content was permanently removed.